**Self-check: four statements about Linked billing, true or false**

Linked billing is the part of Claude Platform OAuth that lets a customer's Claude organization approve a developer's app and pay for its usage. Judge each statement before reading the answer.

**"Once an app adopts Linked billing, all of its Claude API requests must carry a beta header."**
False. The feature is in beta on the Claude API with the header `user-profiles-billing-2026-10-01`, and the header is required only on requests that send `billing_policy`.

**"A customer who clicks Continue without a limit has cleared every spend cap."**
False. That button, on the approval page's **Set a monthly spend limit** screen, saves no new cap. A monthly cap that the customer saved for the app earlier keeps applying, and in its absence the customer's default cap applies. Before the app is live, other cap rules for testing govern instead.

**"Someone with no Claude Platform organization can create one partway through approval."**
True, with a catch. The approval page offers **Set up Claude Platform**, which opens the Claude Console to create an organization and then brings the person back to the approval. Requests billed to that organization get the `user_profile_not_billable` error for as long as it has no billing set up.

**"The endpoints and parameters are fixed, so the integration needs no further attention after release."**
False. Claude Platform OAuth is a Beta Service. It is prerelease software, provided under the developer's agreement with Anthropic (the Commercial Terms of Service, for example) and the Service Specific Terms. During the beta its endpoints, parameters, and behavior can change, and it might not be suitable for production use.